**Saved prompts that stopped running on Pro or Max**

A Pro or Max subscriber may find that prompts once saved in the Claude in Chrome extension don't execute anymore. The text isn't lost: the extension's settings still display it and allow copying. Team and Enterprise users with the classic side panel are the ones for whom these saved prompts remain active; they save one, pick it after typing "/" in the chat, and change or remove it through the extension settings. These items are shortcuts, and skills are the newer way to reuse instructions.